**Q: To add self-checking to an Agent Skill, do I first have to turn our style guide into a Python linter?**

No. The "validator" in a Skill's validation loop (check, fix, check again) is whatever the work gets measured against, and it doesn't need to be executable. For a Skill without code, a reference document fills the role. Put the rules in a file such as `STYLE_GUIDE.md` and refer to it in the Skill's instructions. Claude performs the check by reading the guide and comparing its draft with it.

```markdown
1. Draft your content following the guidelines in STYLE_GUIDE.md
2. Review against the checklist
3. If issues found, revise and review the checklist again
4. Only proceed when all requirements are met
```

The loop has the same shape as a script-based one, with reading and comparing in place of running a command.